**`scroll` and `scroll_to` in the browser use tool**

`scroll` is a member of `browser_toolset_20260801`, the Claude API's browser use toolset, and it scrolls at a viewport position that `target` gives as a `CoordinateTarget`. Its `scroll_direction` is `"up"`, `"down"`, `"left"` or `"right"`. The optional `scroll_amount` counts scroll-wheel notches from 1 to 10, with a default of 3. `scroll_to` works differently: its `target` is a `RefTarget`, an element reference, and it scrolls that element into view. The API does not enforce the notch range, so your application's executor validates it.